"Nothing leaves our network anymore," wrote Dana in the draft of her rollout announcement, after her platform team moved remote coding tasks onto the company's own servers. A reviewer asked whether that sentence was accurate.

It needs correcting. Claude Code self-hosted environments, in public beta on Team and Enterprise plans and off by default, run cloud sessions on hosts the organization operates. Repository checkouts and build artifacts stay on infrastructure Dana's team controls. Session content, however, still goes to `api.anthropic.com`. That remains true even when a runner, the program that executes sessions, is configured to send model requests to Amazon Bedrock or Google Cloud's Agent Platform.

An accurate line would read: "Cloned repositories and build outputs stay on our hosts; session content is still sent to Anthropic." The feature is unavailable to organizations with Zero Data Retention enabled or the HIPAA configuration applied.